**Why drawings or Code charts are missing in Claude Desktop on 3P**

Claude may not draw charts, diagrams, or question forms in Claude Desktop on third-party (3P) even though no administrator listed a tool in `disabledBuiltinTools`. One explanation is the organization's data terms. Being HIPAA-ready means that Claude doesn't draw in conversations. Having zero data retention means that Claude Code's own chart tool, used in Code sessions, is turned off. These two rules are for organizations that are managed from the Enterprise Admin Console.